# Troubleshooting first requests in the "Building with the Claude API" course

These entries cover the Claude Academy course's Python setup: the Anthropic SDK in a Jupyter notebook, calling `claude-haiku-4-5` through `client.messages.create()`.

**A later lesson's setting, such as temperature or a prefilled assistant message, is rejected.** Check whether you switched to a newer model or a newer package version, because newer ones reject those settings. The course expects `claude-haiku-4-5` and the `anthropic<1` package throughout. Its install command holds the SDK below version 1 and adds python-dotenv:

```bash
%pip install "anthropic<1" python-dotenv
```

Its model line is:

```python
model = "claude-haiku-4-5"
```

**The answer ends before it seems finished.** Look at `max_tokens`, the safety limit on response length. With `max_tokens=1000`, `claude-haiku-4-5` stops generating once it reaches 1000 tokens, whether or not it had more to say.

**The answer is far shorter than `max_tokens`.** This is expected behavior. The value is a ceiling and not a target, so `claude-haiku-4-5` does not try to reach it. The model writes what it thinks is appropriate, and the limit only takes effect if the output hits the maximum.

**Displaying the result shows much more than the reply.** The value returned by `client.messages.create()` is a response object, which carries metadata about the request alongside the generated text. If you stored the result in a variable named `message`, the course's basic example pulls out just the text like this:

```python
message.content[0].text
```